`ant auth status` is run twice in a no-downtime migration from a static Claude API key to Workload Identity Federation (authentication by short-lived tokens). Run it first from inside the workload, with federation configured and `ANTHROPIC_API_KEY` still set; inspecting SDK debug logs is an alternative here. The API key wins at this stage because it ranks above the federation tiers. Unset the key everywhere it is injected, then run the command again and confirm that the federation source now wins.